Three maintenance scripts at a chain of veterinary clinics each carry a pasted copy of the same secret and build their request headers by hand. Whenever the secret changes, the developer edits all three. The scripts manage people in the chain's Claude Enterprise (claude.ai) organization through the Admin API.

The simpler setup is one environment variable. Put the Enterprise Admin API key in `ANTHROPIC_API_KEY`, and let the SDK or the `ant` CLI handle the headers. Both send the key and the `anthropic-version` header on their own. In Python, the client needs no arguments:

```python
client = anthropic.Anthropic()

users = client.organization.users.list(limit=20)
```

The `anthropic-version` header is required on every request. A script that still uses cURL has to add it explicitly, next to the key in `x-api-key`. The key also needs the scope matching the call, here `read:members`.